A warehouse worker brings a civil rights clinic a letter from a California agency saying he may now take his employment claim to court. The student assigned to him pencils in a filing date and wants to know whether it is in the right neighborhood.

The California plausibility bands in Anthropic's legal-clinic plugin (Claude for Law School Clinics) have a row for this. A FEHA right-to-sue lawsuit is put at about 1 year from the right-to-sue (RTS) notice issued by the CRD, citing Gov. Code § 12965. The row warns that older accrual rules may apply pre-amendment, so the student has to check which rules govern this client's claim.

A plausibility band is a rough window, not a computation. If the date she enters through `/legal-clinic:deadlines --add` falls outside it, the flow flags the date for re-check, and she recomputes against the statute.